`ONBOARD.md` in Anthropic's oncall-kit suggests four useful asks for the Claude on-call agent:

```
@Claude what's the state of things — safe to merge?
@Claude what happened with <service> last week?
@Claude why did you page me last night?
@Claude what can you access from this channel?
```

For more depth it points to three files: `README.md` for how the setup was built and why, `ONCALL.md` for the policy (thresholds, routing, escalation), and `lessons.md` for what the team has learned, newest first.